**Q: So DoorDash thinks iOS specialists are obsolete?**

No. Co-founder Andy Fang told Anthropic's Boris Cherny that DoorDash still needs domain experts, with iOS as his example, for particular parts of the architecture, memory management, latency and performance. What changes is the number: a whole team does not have to be iOS experts, and far fewer will do. Fang sees those experts acting as gatekeepers who build agents to check for the things they care about, or who write their architectural principles in MD (markdown) files. Many more people can then work as generalists who move fluidly across the codebase, a mindset change he said people need to get more comfortable with.